Zero data retention (ZDR) affects how a Claude API organization can approach HIPAA readiness, the arrangement for handling protected health information (PHI) under a Business Associate Agreement (BAA). An organization with a ZDR arrangement can't use the self-serve HIPAA configuration in the Claude Console. For how the BAA applies in that situation, Anthropic points to its HIPAA Implementation Guide, available from the Anthropic Trust Center at https://trust.anthropic.com/resources.